Unstructured Transform, a document plugin in the Claude marketplace, can enrich the structured elements that it partitions out of a document by running vision-language passes. These passes are image and table descriptions, table-to-HTML conversion, named-entity recognition and generative OCR. Enrichment is an optional part of the plugin's configurable pipeline, which also chunks content for retrieval and generates embeddings.